**Managing workspaces through IAM on Claude Platform on AWS**

*We automate workspace setup and teardown. Which actions should the automation role hold, and how does CloudTrail categorize the calls?*

Workspace routes on Claude Platform on AWS live under `/v1/organizations/workspaces` and use five actions in the `aws-external-anthropic` namespace:

- `POST /v1/organizations/workspaces` requires `CreateWorkspace`.
- `GET /v1/organizations/workspaces` requires `ListWorkspaces`.
- `GET /v1/organizations/workspaces/{id}` requires `GetWorkspace`.
- `POST /v1/organizations/workspaces/{id}` requires `UpdateWorkspace`.
- `POST /v1/organizations/workspaces/{id}/archive` requires `ArchiveWorkspace`.

Archiving has its own action, so `UpdateWorkspace` doesn't authorize it. CloudTrail classifies all five as Management events, because they are organization-scoped control-plane operations. That differs from inference calls such as `POST /v1/messages`, which are Data events.